Dmitri, a game designer, split this week's Claude work between Fable models for writing quest dialogue and other Claude models for spreadsheet balancing. He has a free offer waiting and wants to know whether redeeming it wipes his whole week clean.

If the offer is a Fable limit reset, it won't. This type of Claude limit reset, given occasionally to eligible plans, returns only the weekly usage Dmitri spent on Fable models. The weekly usage from his balancing work on other models remains counted. The five-hour limit is treated differently: if his account has one, the Fable limit reset refills it completely, and that refill includes usage from non-Fable models. So the dialogue work comes off his weekly total, the balancing work stays on it, and his session window is full again. He redeems it from Settings > Usage with "Reset for free."